Getting back only the end of an answer was the earlier result when output ran past the token limit in part of Claude Code. Version 2.1.325 replaced that outcome with a fresh request for the complete answer in shorter form. The improvement applies to subagents that are cut off at the output token limit.